**Where @claude's BigQuery endpoint reference lives**

An endpoint-by-endpoint description of the BigQuery REST API, covering jobs, query configuration, datasets and more, is kept for @claude in a file named `api.md`. That file is a reference belonging to the bigquery-api skill, which ships inside the bigquery plugin. The plugin sits alongside others for services such as Asana, Confluence and Datadog, because the collection follows a one-plugin-per-service design. The collection itself is the `anthropics/claude-tag-plugins` repository on GitHub, which Anthropic publishes to connect the agent to common SaaS services.